**Troubleshooting: an agent proxy rule disappeared and the cause is unclear**

*Symptom.* A rule that governed a session's outbound requests is gone from its agent proxy profile, and nobody recalls removing it.

*Where to look.* Query the Claude Compliance API for rule deletions:

```
GET /v1/compliance/activities?activity_types[]=ccr_agent_proxy_rule_deleted
```

Keep paging until `has_more` is `false`, since a page can hold fewer than `limit` activities while more remain. Each `ccr_agent_proxy_rule_deleted` activity identifies the removed rule in `rule_id` (like "apr_01HX...") and the profile it belonged to in `profile_id` (like "capp_01HX..."). The boolean `deleted_with_profile` and the optional `cascade_trigger_credential_id` point to the cause. At most one of those two is ever set.

*Diagnosis.*

| What the activity shows | Cause |
|---|---|
| `deleted_with_profile` is true | The whole profile was deleted and the rule went with it. `profile_id` names the deleted profile. |
| `cascade_trigger_credential_id` is set | A DeleteAgentProxyCredential call cascaded to the rule, which referenced that credential through inject_credential. |
| Both are unset | The cause was a direct DeleteAgentProxyRule call or a provisioning-link reject. |

*Resolving the last row.* A provisioning link lets a teammate submit a credential into a profile, which also creates a disabled rule. If an organization owner rejects the submission (RejectAgentProxyProvisionedCredential), that rule is deleted. The reject also emits a CcrAgentProxyProvisioningCredentialRejected activity, whose type is `ccr_agent_proxy_provisioning_credential_rejected`, in the same batch and with the same `rule_id`. A matching `rule_id` there identifies the deletion as a reject. With no such companion activity, the remaining explanation is a direct DeleteAgentProxyRule call.